**One civil element chart across the life of a case: a timeline**

The `/claim-chart` skill belongs to the Litigation Counsel plugin in Anthropic's claude-for-legal repository. In civil mode it builds an element chart, a table that maps each element of a cause of action or defense to cited evidence and gives each element a state such as `supported`, `disputed`, `gap` or `needs-discovery`. Step 5 of the civil workflow tells Claude to ask which phase the case is in. The chart is the same in all four phases, and only the framing of the output changes.

**1. Pre-filing or pleadings.** The question is whether the complaint alleges each element with plausibility under *Ashcroft v. Iqbal*, 556 U.S. 662 (2009) and *Bell Atl. Corp. v. Twombly*, 550 U.S. 544 (2007). An element pleaded on information and belief, with no factual support, is treated as a 12(b)(6) target.

**2. Discovery.** Attention moves to the elements in a `gap` or `needs-discovery` state. For each one, the output addresses what discovery is needed: which witnesses, which document custodians, which interrogatories and which requests for admission (RFAs).

**3. Motion for summary judgment (MSJ).** Each element is tested for a genuine dispute of material fact. A `supported` cell for the movant, with no contradicting evidence, is "summary-judgment ammunition" in the skill's words, while a `disputed` cell is "MSJ-defeating."

**4. Trial.** The framing becomes an order of proof. It asks which witness proves element 1, which exhibit proves element 2, who authenticates and what the foundation is. At this stage the chart becomes the trial outline.